**Q: One of our engineers has a Standard seat on our older Claude Enterprise plan and needs Claude Code by next week. Who can fix that, and where?**

An Owner of the organization can do it in **Organization settings > Organization**. On an older Enterprise plan with Standard and Premium seats, Claude Code comes with the Premium seat, so the Owner either purchases a Premium seat or reassigns an existing one to the engineer. The same location serves older Enterprise plans that have Chat and Chat + Claude Code seats, where the seat to purchase or reassign is Chat + Claude Code. Once the engineer holds a qualifying seat, they can install Claude Code and authenticate with the Enterprise account. New and self-serve Enterprise plans skip all this, since their seat already includes Claude Code.